Aptus.AI - NextOS is a plugin listed in the Claude marketplace. Its role is to bring the Aptus.AI legal platform into an AI assistant. At present, what the plugin hands to the assistant is the legal research capability of NextOS, so that a user can ask what a law, regulation or court ruling provides on a given point without leaving the conversation.